The NDA review that Claude produced for Simone, a junior associate, looks polished, and the deal owner is waiting. She's about to forward it unread.

A legal review from Claude should be read and evaluated before it's used or shared. Simone works through three checks in this order:

1. She locates every quoted clause in the counterparty's draft and confirms both the wording and the section number.
2. Wherever the review says "no clause found," she searches the draft herself.
3. She compares the findings with her own redline from that negotiation.

If something turns out to be wrong, she tells Claude in the same chat and asks it to correct the review. Asking Claude to cite sources and state assumptions makes the checks easier. Anthropic's AI Fluency course calls this kind of evaluation discernment.